Rafael is designing the interface for an agent application and plans a green "safe" badge for any downloaded workflow whose checksum matches. His company's traffic to outside servers passes through a gateway, and he assumes the check would expose any rewriting along the way.

SEP-2640, the MCP Skills Extension proposal (created 2026-04-23, status Final), rules out that assumption. The SHA-256 digests in a skill's `resources` list are unsigned, and the server that supplies the content also supplies them. A match proves that the listing and the content are consistent, not that either is trustworthy. Any intermediary on the path, such as a gateway, can rewrite both together. Hosts like Rafael's application must still verify each listed file against its digest, but they MUST NOT treat a digest match as a security boundary, so the badge would claim more than the check shows.